A network appliance engineer maintains a daemon with dozens of optional features. She wants to know which code an outsider can reach early under any setting, and she is unsure whether one security pass answers that along with her questions about defaults.

The attack-surface-analysis skill in the Claude Security plugin for Claude Code splits the work into stages. Stage 2, the Early Reachability Audit, answers her main question: it is configuration-independent identification, treating every configuration-gated branch as takeable because the operator, not the attacker, chooses the configuration. Stage 1 covers what the default configuration reaches and gates what default functionality does not use. Stage 3 covers how non-default configuration combinations interact, either by silently disabling enforcement or by leaving accepted-but-inconsistent state. She looks to stage 2 for the map across all configurations, stage 1 for defaults, and stage 3 for option combinations.